The default egress policy for self-hosted Claude Managed Agents sandboxes on Kubernetes (`egress.mode: publicInternet`) blocks private ranges, so an operator's own addresses outside those ranges must be excluded by hand, ahead of the first session. They are the API endpoint, written as a `/32`, and whichever pod, service or node ranges fall outside, including sandbox nodes with public addresses, which a private cluster or private node pool avoids. If every one of them is already within the blocked ranges, set `egress.clusterIsPrivate: true`. In any other case they go in `egress.clusterCIDRs` of the `cma-sandboxes` Helm chart.